After finishing the Claude Academy course "Claude with Amazon Bedrock", Tomasz drafted a plan for his logistics team. He wanted to make shipment records available as tools, and he budgeted time for two programs: one that offers the tools and one that connects to them. The course had him write both, so he assumed that every project needed both.

In MCP, an open standard, the program that offers tools is the MCP server, and the component that lets an application communicate with it is the MCP client. A developer normally implements one or the other, not both. The course builds the pair only to show how they work together. If Tomasz's goal is to offer shipment tools, the server is his side of the work. If his goal is to let an application reach an existing server, he writes the client.